A game studio's tools programmer has AWS request signing set up for Claude Platform on AWS and is filling in the header list of his hand-written HTTP wrapper. An administrator sent him a workspace ID, and he can't see a spot for it in the URL.

On this platform the workspace ID travels in a header. Anthropic's Claude Platform on AWS example for the beta Create a Message endpoint (the Messages API, at `https://aws-external-anthropic.$AWS_REGION.api.aws/v1/messages`) sends these three headers alongside the AWS SigV4 credentials:

```bash
-H 'Content-Type: application/json' \
-H 'anthropic-version: 2026-10-21' \
-H "anthropic-workspace-id: $ANTHROPIC_AWS_WORKSPACE_ID"
```

`anthropic-workspace-id` takes his workspace ID, read here from the `ANTHROPIC_AWS_WORKSPACE_ID` variable. `anthropic-version` gives the API version, `2026-10-21`. `Content-Type` declares the body as JSON. The AWS session token has its own separate header, `x-amz-security-token: $AWS_SESSION_TOKEN`.